Context rot names what happens to a language model as the number of tokens in its context climbs: accuracy degrades, and so does recall. The context window, meaning the text that a Claude model can reference while responding, can take longer and more complex prompts when it is larger. Because of context rot, however, extra material does not automatically produce better results. For a developer on the Claude API, choosing what goes into the window matters as much as the amount of room the window offers.